`generate_tool_call_response()` in Python and `generateToolResponse()` in TypeScript serve one purpose in the Claude SDK tool runner (beta): each gives the loop body a turn's tool results before the runner sends them to Claude. Call the method when the message's `stop_reason` is `tool_use`.

```python
if message.stop_reason == "tool_use":
    tool_response = runner.generate_tool_call_response()
```

```typescript
const toolResultMessage =
  message.stop_reason === "tool_use" ? await runner.generateToolResponse() : null;
```

After spotting an error in the results, you can raise (Python) or throw (TypeScript) to end the loop, or log the error and continue so that Claude handles it.